**The type line for `BetaAnalyticsClaudeTagCategory` in the Claude API docs reads `"dm" or "engaged" or "monitoring" or 2 more`. So there are five categories in total, correct? What are the other two?**

Correct, there are five. The two that the abbreviated line leaves out are `"proactive"` and `"scheduled"`. The complete set of values for `BetaAnalyticsClaudeTagCategory` in the beta organization Analytics API is:

- `"dm"`
- `"engaged"`
- `"monitoring"`
- `"proactive"`
- `"scheduled"`

A value of this type is one of those five strings. If you are building a lookup table or a switch statement for Claude Tag categories, it needs an entry for each, including the two hidden behind "2 more".